Equal cost is not enough to replace a Claude app's current configuration, even when a change behaved exactly as forecast. Consider a prompt edit whose predicted effect is plainly visible in the eval data while the bill stays level with the incumbent's. An eval-driven cost search requires a saving that strictly exceeds a margin registered in advance, which is the cost-margin gate, and a tie falls short of it. The outcome is a rejection, described as an edit that didn't bite.